**RS256 as an opt-in for Claude sign-in ID tokens**

RS256 is the alternative signature algorithm for ID tokens issued by signing in with Claude, a Beta Service. An app receives RS256 tokens only after it is switched to that algorithm in the Claude Console; until then its ID tokens are signed with ES256. Both names appear in the discovery document at `https://identity.anthropic.com/users/.well-known/openid-configuration`. A validator should still allow just the algorithm the app is configured for, and the one exception is the period of a switch.